How little configuration does filtered web search take in Python? Two keys in one tool dictionary are enough. The Messages API request below asks Claude Opus 5.6 for live stock prices and a calculation on them. Dynamic filtering, in which the model runs code to keep only relevant search results, applies by default because the tool type is `web_search_20260318`.

```python
client = anthropic.Anthropic()

search_tool = {"type": "web_search_20260318", "name": "web_search"}

response = client.messages.create(
    model="claude-opus-5-6",
    max_tokens=4096,
    messages=[{"role": "user", "content": "Search for the current prices of AAPL and GOOGL, then calculate which has a better P/E ratio."}],
    tools=[search_tool],
)
print(response)
```